A newsroom developer merges a change to a fact-sheet extension, sees the repository synchronize into Claude, and finds reporters still getting the old behavior. Nobody has pinned the plugin.

With content scanning on in a Claude Enterprise organization, this can be normal. A plugin version stored by a Git synchronization or saved in claude.ai might **wait** for its content scan: it is stored, while the served version, the one members receive, stays as it was. On an unpinned organization-owned plugin, a version from those origins that does not wait is served at once.

Waiting occurs elsewhere too. Versions of member-owned plugins can wait in the same way, and a version saved in claude.ai can wait on a pinned plugin. Through the Plugins API, the developer fetches `GET /v1/organizations/plugins/{plugin_id}`. During a wait, `latest_version_id` and `served_version_id` hold different values.